Priya's developers already point Claude Code at the company gateway, and she was about to work out a second address for the desktop app. She also has a test laptop running a small local proxy without TLS.

She needs only one address. In Claude Desktop on 3P (deployed with a third-party inference provider, here Microsoft Foundry), `inferenceFoundryBaseUrl` takes the same value as Claude Code's `ANTHROPIC_FOUNDRY_BASE_URL`, such as `https://llm-gateway.example.com/foundry`. The value must use `https`. One exception covers her test laptop: a value from an MDM profile or the local configuration file may use `http` for a proxy listening on the device's own loopback address. A bootstrap server response cannot deliver a loopback value, so she sets the test laptop's address through MDM or the local file.